A streamed response reaches a Rust program in pieces, yet the program often wants the whole message at the end, for instance to report the output token count. The Claude API Rust SDK can put the message together while it streams. To request that, chain `accumulate()` onto the streaming call, ahead of the `.await`:

```rust
let mut stream = client.messages().create_stream(params).accumulate().await?;
```

Events are still available from `stream.try_next()`, and the assembled result comes from `stream.final_message().await?`. The order to remember is `create_stream(params)`, then `accumulate()`, then `.await`.